**An Anthropic program we're approved for isn't offered on one of the cloud platforms we use for Claude. Would linking that account get around it?**

It wouldn't. Linking an AWS account, Google Cloud project, or Azure subscription proves to Anthropic that your organization administers it, so that approved programs can apply there. A link can't make a program work on a platform that doesn't offer that program.

Check availability before you link. For the Cyber Verification Program, which gives approved organizations more access, the Claude Help Center lists the platforms that offer it: https://support.claude.com/en/articles/14604842-cyber-verification-program#h_fd157f3bb1